**Q: Can the Anthropic Go SDK redact something in a Bedrock memory store? I can't find a redact method on `Memories`.**

Yes, redaction is available for memory versions. The beta method in anthropic-sdk-go is `client.Beta.Bedrock.MemoryStores.MemoryVersions.Redact`, and the `Memories` service has no method of that name. Pass a context, the `memoryVersionID` string of the version to redact, and an `anthropic.BetaBedrockMemoryStoreMemoryVersionRedactParams` value.

```go
// params is an anthropic.BetaBedrockMemoryStoreMemoryVersionRedactParams
version, err := client.Beta.Bedrock.MemoryStores.MemoryVersions.Redact(ctx, memoryVersionID, params)
if err != nil {
	return err
}
```

The request is a POST, not a DELETE: `POST /v1/memory_stores/{memory_store_id}/memory_versions/{memory_version_id}/redact`. The method returns `(*anthropic.BetaManagedAgentsBedrockMemoryVersion, error)`, the same type that `MemoryVersions.Get` returns.